**The format of `inferenceGatewayOidc` in MDM**

`inferenceGatewayOidc` holds the identity provider settings for Claude Desktop single sign-on to an LLM gateway. It is a single MDM key, and its value is a JSON string. Don't split it into separate keys such as `inferenceGatewayOidc.clientId`. A macOS `.mobileconfig` payload for Okta looks like this:

```xml
<key>inferenceCredentialKind</key>
<string>interactive</string>
<key>inferenceGatewayOidc</key>
<string>{"issuer":"https://YOUR_ORG.okta.com","clientId":"YOUR_CLIENT_ID","redirectPort":53180}</string>
```

The in-app **Export** writes this format correctly without manual editing.